Gamma is not limited to slide decks. The visual communication platform, which is listed on the Claude Marketplace as powered by Claude, can also build websites, one-pagers, proposals, reports and social content. All of these formats are made in the same platform, a capability that Gamma's listing titles "Go beyond slides."